A faster Claude API application is not shown to be a better one until an eval confirms that its answers held up. Where no eval exists, every change carries unverified risk, timings indicate only a direction, and unmeasured seconds cannot be claimed as savings. The user may still decide to ship such a change. In that case `/claude-api latency-optimize` makes the diff on request and marks it, along with the report and any commit message, "quality not checked".